Output from the tool runner, the beta SDK helper that executes Claude's tool calls, can be read by iteration or by awaiting. In the Anthropic Python SDK, loop over the object returned by `client.beta.messages.tool_runner(...)`:

```python
for message in runner:
    print(message)
```

In the TypeScript SDK, awaiting `client.beta.messages.toolRunner({...})` yields the final message. With that result stored as `finalMessage`, its text blocks are printed like this:

```typescript
for (const block of finalMessage.content) {
  if (block.type === "text") {
    console.log(block.text);
  }
}
```